**Q: Running lots of concurrent Modal sandboxes of the claude-cookbooks research agent, and some session writes go missing. Fix?**

The Modal hosting guide in Anthropic's claude-cookbooks repository anticipates this. By default the deployment keeps session transcripts on a `modal.Volume` mounted at `/data`, and the guide warns that `modal.Volume` has explicit commit semantics. If your workload has many sandboxes writing many sessions concurrently and you see lost writes, the guide recommends switching to a `SessionStore` backed by Modal `Dict` or by an external store. That is also what the Tier 3 Kubernetes deployment uses. The recommendation is conditional: it applies when concurrent writes are being lost.